**Q: My understanding is that tau2's `--seed` is pointless when sweeping Claude models. True? And should I select tasks with `--num-tasks`?**

True, according to the tau2-bench reference in the eval-audit-and-sweep skill from the Picking the Right Model workshop. It says tau2 forwards `--seed` to the LLM call but Anthropic ignores it, so the flag should not be passed. A "trial" in the sweep is just an independent rerun of the same configuration.

For task selection, the reference prefers `--task-ids ...` over `--num-tasks N`. The latter takes `tasks[:N]`, the first N tasks in the list, while `--task-ids` names each task so that the set is explicit. The workshop demo passes its 20-task airline subset that way.